**Our outbound proxy wants a fresh auth header, and we have a little CLI that prints one. Can the Claude Code self-hosted runner call it?**

Yes. Give the runner `--proxy-authorization-command <command>`, or set `SELF_HOSTED_RUNNER_PROXY_AUTHORIZATION_COMMAND`; it is unset by default. The runner executes that shell command for every connection to your egress proxy, trims its stdout, and sends the result as the `Proxy-Authorization` header value.

```bash
claude self-hosted-runner --proxy-authorization-command "/usr/local/bin/print-proxy-token"
```

The flag needs `HTTPS_PROXY` or `HTTP_PROXY` to be set and Claude Code v2.1.238 or later. You can't combine it with `--proxy-authorization-file`, which reads the header value from a file instead. The runner is the process that executes Claude Code cloud sessions on your own hosts, and self-hosted environments are in public beta on Team and Enterprise plans.